**Q: I assumed the morning-note skill in Anthropic's earnings-reviewer plugin always delivers a multi-page Word report. True?**

That is mistaken on both format and length. The Output step of the morning-note skill in anthropics/financial-services calls for Markdown text for email or Slack distribution, and for a Word document only if formal distribution is needed. On length, it caps the note at 1 page. The skill states its reasoning directly: "Keep to 1 page max — PMs and traders won't read more", where PMs are portfolio managers. This fits the skill's other brevity target, which is that a morning note should be readable in 2 minutes.